**Pre-project lookup: can Claude Managed Agents run on my platform and model?**

Settle these questions before you plan an integration with Claude Managed Agents, which is a beta feature.

**1. Is the platform covered?** The beta is offered on four platforms: the Claude API, Amazon Bedrock, Claude Platform on AWS, and Claude Models on Google Cloud (Anthropic managed). Its beta header is `managed-agents-2026-04-01`.

**2. Is the model supported?** Find the exact model ID in this table.

| Family | Supported model IDs |
| --- | --- |
| Fable | `claude-fable-5-2`, `claude-fable-5-1`, `claude-fable-5` |
| Mythos | `claude-mythos-5-2`, `claude-mythos-5-1`, `claude-mythos-5`, `claude-mythos-preview` |
| Opus | `claude-opus-5-6`, `claude-opus-5-5`, `claude-opus-5`, `claude-opus-4-8`, `claude-opus-4-7`, `claude-opus-4-6`, `claude-opus-4-5-20251101` |
| Sonnet | `claude-sonnet-5-6`, `claude-sonnet-5-5`, `claude-sonnet-5`, `claude-sonnet-4-6` |
| Haiku | `claude-haiku-5-5`, `claude-haiku-4-5-20251001` |

Two of these IDs end in a date, `claude-opus-4-5-20251101` and `claude-haiku-4-5-20251001`. The rest have no date suffix.

**3. Which data arrangements apply?** Managed Agents is not currently eligible for Zero Data Retention (ZDR) or for coverage under a HIPAA Business Associate Agreement (BAA). One exception exists for ZDR: self-hosted Managed Agents under Legacy ZDR. A session is a stateful resource, so its transcript persists until you delete it. When the sandbox is self-hosted, you decide whether to retain or delete the copies of tool inputs and outputs that sit on your own infrastructure.